# The Plugin object and its `reach` classification

In the Claude Plugins API (Claude Enterprise only, excluding organizations with HIPAA readiness enabled), Create Plugin returns an object with `type: "plugin"`. It carries `id`, `name`, `marketplace_id`, `created_at` in RFC 3339, and `latest_version_id`, the newest version. Several other fields describe the *served version*, the one claude.ai serves to members: `description`, `display_name`, `components` (null when not enumerated), `content_scan` (null when unscanned), and `reach`.

`reach` states how far the served version reaches. It is `remote`, `privileged`, `contained`, or `null` if unclassified.

**`remote`** is checked first. The version declares an MCP server or a CLI, or something that counts as one.

**`privileged`** applies to a version that is not `remote` but meets one of these conditions:

- It declares a hook of any type (even one that posts to a URL), a monitor, a language server, settings, or a Claude Code workflow. Any file in a root `workflows/` folder counts as a workflow.
- A skill, command, or other Markdown file pre-approves tools in its frontmatter through `allowed-tools`. An empty value does not count, nor does one naming only `AskUserQuestion`, `TodoWrite`, and `ToolSearch`.
- A skill or command contains a shell command marked with `!`, or text that could turn into one once an argument or plugin option is filled in. Claude Code can run such a command while loading the text. Other Markdown can count as well, for example any `SKILL.md`, or every Markdown file when the server cannot tell which ones Claude Code would load.

**`contained`** covers what remains. A version is not marked `contained` if a Markdown file that could change the value was unreadable or past a size limit.